Two app counts, 10,000+ and 8,000+, appear together on a single Claude marketplace page. The larger number belongs to the headline description, which speaks of automating workflows across that many apps. The smaller number belongs to the body text, which speaks of connecting that many apps to an AI workflow. The page carrying both figures is the listing for the Zapier plugin.